Teams that want to engage customers, collaborate internally, and scale their communication with AI, while keeping the personal touch, are the audience named for one business phone system in the Claude marketplace. The plugin is called Quo, and its marketplace entry calls it a next-generation business phone system built to help with those three aims.